**Q: Our team is split. Half of us live in IAM, and the other half don't want to deal with federated AWS logins. How can Claude Code authenticate to Claude Platform on AWS?**

Claude Code supports two methods for Claude Platform on AWS. The first is AWS credentials with SigV4 request signing: you authenticate as an IAM principal, and the credentials come from the standard AWS credential chain. The second is a workspace API key, a long-lived key that you generate in the AWS Console, which is useful when you don't want to manage federated AWS credentials. Pick whichever fits how your team manages access. If both are present, the workspace API key takes precedence and the AWS credentials in the environment are ignored.